**Worked exercise: true or false about the Claude Files API**

The Files API accepts an upload, assigns it a `file_id`, and lets later requests reuse the file by that ID. Judge each statement before reading its answer.

**1. "On Claude Platform on AWS, only some models can use the Files API in a Messages API request."**
False. Availability with the Messages API covers all models there, exactly as it does on the Claude API and on Claude Models on Google Cloud (Anthropic managed). The file type remains a separate condition: a model has to support that type for the `file_id` reference to work. Images are supported on all current Claude models.

**2. "A Microsoft Foundry app can place a `file_id` in a Messages request."**
True. On Microsoft Foundry (hosted on Anthropic), the Files API is available with the Messages API on all models, using a `document`, `image` or `container_upload` block.

**3. "Foundry also lists file support for Managed Agents."**
False. Managed Agents can mount uploaded files in a session's sandbox on the platforms that list it, but Foundry's entry for the Files API names the Messages API alone.

**4. "The Files API has stable status, so it is HIPAA eligible."**
False. The Files API is stable on all four supported platforms, yet its status for HIPAA (the US Health Insurance Portability and Accountability Act) is not eligible. Release status and data handling status are separate properties.

**5. "The data handling status is tied to a named endpoint."**
True. The applicable endpoint is `/v1/files`. It is ineligible both for HIPAA and for zero data retention (ZDR).